To archive Claude's replies as dictionaries, a film-review aggregator reaches one level down into the underlying HTTP object and calls `r.http_response.json()`. The maintainer, now moving to 1.x of the `anthropic` Python SDK, wonders whether dozens of such lines must be rewritten.

They can stay. In 0.x, going through `r.http_response` was the only way to get JSON or body iterators from a `.with_raw_response` result, and that route still works in 1.x.

New code has a shorter path. The 1.x classes, `APIResponse` for sync clients and `AsyncAPIResponse` for async clients, expose `json()`, `iter_bytes()`, `iter_text()` and `iter_lines()` directly:

```python
# sync client
data = r.json()

# async client
data = await r.json()

# async client, iterating over the body
async for chunk in r.iter_bytes():
    ...
```

On a sync client, `r.iter_bytes()`, `r.iter_text()` and `r.iter_lines()` are called without `await`.